Claude Code cloud sessions and Remote Control are each a permission within Enterprise custom roles on Claude Enterprise accounts. Because access is attached to a role, an organization can give these features to the teams that are ready for them and does not have to enable them for the whole organization at once. Anthropic's claude.com changelog describes this team-by-team rollout as something the role permissions now make possible.